**I'm new to this. How do I tell the evaluation tool in the claude-code-security-review repository which pull request to check?**

You pass the pull request as an argument on the command line. The SAST (Static Application Security Testing) Evaluation Tool in anthropics/claude-code-security-review is run on a single PR like this:

```bash
python -m claudecode.evals.run_eval example/repo#123 --verbose
```

Here `example/repo#123` is a placeholder that you replace with your own target. This PR specification follows the format `owner/repo#pr_number`: the repository owner, a slash, the repository name, a `#`, and the pull request number. It is a required positional argument, so it is given by position with no flag in front of it and cannot be omitted. The `--verbose` flag in the example enables verbose logging.